**Directory sync shows `current_value` "Off", `desired_state` "On", and yet `rating` is `passed`. Is the Compliance API's Security posture response buggy?**

That's expected; look at `status`. Every control with an accepted risk in effect is rated `passed`, whether or not it meets its recommended value:

```json
{
  "id": "directory_sync_enabled",
  "status": "failed_check_accepted_risk",
  "rating": "passed",
  "current_value": "Off",
  "desired_state": "On"
}
```

In this abridged entry the automatic check fails and someone accepted the risk. The manual-control counterpart is `attested_accepted_risk`. Filter on those two statuses to separate accepted risks from other passes.

The `descriptive` rating needs a similar second look. It includes `not_evaluated`, which means that the setting, or another setting that decides whether the control applies, could not be read.